**Decision guide: does the 45-minute Claude Code on Amazon Bedrock session match your goals?**

Code with Claude includes a session on Claude on AWS, described on claude.com. These questions compare a developer's aims with what that description offers.

**Do you want Claude Code running in Amazon Bedrock?** Bedrock is the platform that the description names. Standing up Claude Code there is the first activity listed, and the environment promised at the end is also on Bedrock.

**Does your team have conventions that Claude Code should learn?** According to the description, attendees will "teach it your team's conventions with CLAUDE.md." In this session, CLAUDE.md is how a team's own ways of working are passed to Claude Code.

**Do you have routine work that you would like to reuse?** The third activity is to "turn your everyday workflows into reusable agent skills." An attendee's ordinary workflows are the starting material, and agent skills are the reusable form they are turned into.

**How much time can you give?** The description allots 45 minutes for the setup, the CLAUDE.md work and the agent skills together.

**What do you expect to have afterward?** The description says that attendees will leave with an agentic development environment on Bedrock, and it applies two qualifiers to that environment: it will be working, and it will be team-tuned. This is the description's forward-looking promise to attendees.

A developer who wants Claude Code on Bedrock, has team conventions to teach it and has everyday workflows to convert is asking for the same three things that the session description lists.